Wiz's migration of the Python library pypdf to Go, done with Claude Code, gave its Data Security Posture Management (DSPM) team full ownership of PDF parsing for the first time. According to Anthropic's customer story, the team consolidated fragmented implementations into a single codebase that runs consistently across CLI tools, cloud buckets, and virtual machines. Issues that had been unfixable in the open-source library, such as inadequate Hebrew language support, could now be patched directly.